A data engineer at an online retailer, Chiara uses Claude on Google Cloud in the Anthropic managed offering. She wants to read the details of one edition of a skill, and she is unsure where her project and workspace belong in the request and how to authenticate.

For Google Cloud (Anthropic managed), the beta Skills API's Get Skill Version call puts both the project and the workspace ID in the URL:

```bash
curl https://claude.googleapis.com/v1/projects/$ANTHROPIC_GOOGLE_CLOUD_PROJECT/locations/global/workspaces/$ANTHROPIC_GOOGLE_CLOUD_WORKSPACE_ID/invoke/v1/skills/$SKILL_ID/versions/$VERSION \
    -H 'anthropic-version: 2026-10-21' \
    -H "Authorization: Bearer $(gcloud auth application-default print-access-token)"
```

The host is `claude.googleapis.com`, the location segment is `global`, and the usual path `/v1/skills/{skill_id}/versions/{version}` follows `/invoke`. Authentication uses an access token that `gcloud auth application-default print-access-token` prints, sent as a bearer token. Chiara fills in the skill's ID and either a version ID or `latest`.